# Reading `ant auth status` line by line

`ant`, the command-line tool for Claude Platform, can take its credential from several places, so it ships a command that says which one it chose. After an interactive OAuth sign-in under the `default` profile, `ant auth status` prints something like this:

```text
Active profile:  default
Config dir:      ~/.config/anthropic
Profile config:  ~/.config/anthropic/configs/default.json
Credentials:     ~/.config/anthropic/credentials/default.json

Credentials
  (active) * Profile (user_oauth) [via active_config]       sk-ant-oat01-EXA...
...

Workspace
  (active) * Workspace                                      wrkspc_01... (Engineering)
```

**The header.** A profile is the name under which the CLI stores a sign-in. The first four lines give the active profile, the configuration directory, and the two files that belong to that profile: its config under `configs/` and its stored credential under `credentials/`.

**The Credentials block.** The selected source is one of five kinds: an API key environment variable, an OAuth sign-in, federation, Google Cloud, or a profile. The row marked `(active)` is the winner. Here it reads `Profile (user_oauth) [via active_config]`, followed by the start of a token, `sk-ant-oat01-`. If you set the CLI up for Claude Models on Google Cloud (Anthropic managed), you want the `Google Cloud` row to carry that mark instead. When you supply the project and workspace through `--google-cloud-project` and `--google-cloud-workspace-id`, give `ant auth status` those same flags. The alternative to the flags is the variable pair `ANTHROPIC_GOOGLE_CLOUD_PROJECT` and `ANTHROPIC_GOOGLE_CLOUD_WORKSPACE_ID`.

**The Workspace block.** This row shows the `wrkspc_01...` ID that the active token is scoped to, with the workspace's name in parentheses.

Those `(active)` rows are what you read when a workload has picked the wrong credential or workspace. The command describes state and performs no health check, so a script shouldn't branch on its exit status.